# Following one field: message `name` across roles in Claude's OpenAI compatibility layer

Multi-speaker chat code written for OpenAI often labels messages with `name`. When that code is tested against Claude through Anthropic's OpenAI SDK compatibility layer, the label is disregarded for the five roles below, yet one of them cannot omit it.

| Role | `name` | Supported content |
| --- | --- | --- |
| `system` | Ignored | `content`, hoisted |
| `developer` | Ignored | `content`, hoisted |
| `user` | Ignored | String, or `text` and `image_url` parts |
| `tool` | Ignored | String, or `text` parts |
| `function` | Required, value ignored | String |

"Hoisted" means that `system` and `developer` messages are moved to the beginning of the conversation as part of the initial system message. The layer draws no distinction between those two roles.

For a group chat, the consequence is that `name` cannot tell Claude who spoke. Writing the speaker into the content keeps the information in a supported field:

```python
{"role": "user", "content": "Priya: can we meet on Thursday?"}
```

User content has further rules. An `image_url` part works through its `url`, with `detail` ignored, and a part of type `input_audio` or `file` returns a 400 error.

The two roles that deliver function results differ most. A `tool` message has the fully supported `tool_call_id` field, and its `name` plays no part. A `function` message must include `name`, although the layer does nothing with the value:

```python
{"role": "function", "name": "check_calendar", "content": "Thursday is free"}
```